So that Claude calls a tool at correct and appropriate times, Anthropic holds the natural language descriptions in listed MCP servers and Skill folders to a strict standard. A description states narrowly and without ambiguity what the tool or capability does and when to invoke it. It reflects exactly what the software delivers, so promised features that are missing and unexpected functionality are both ruled out. Wording that conflicts with, or causes confusion with, other listed software is disallowed. The Anthropic Software Directory Policy applies this standard to the category it names Instructional Software.